# How to lay out the results of a Claude API speed-up effort

Once latency changes to a Claude API workload have been timed, the write-up decides what the reader can learn from them. These steps apply when at least one measured change raises the bill.

1. **Pick two headline configurations.** One is the fastest setup that costs no more than the workload costs today. The other is the fastest setup inside the cost limit that the workload's owner set.
2. **Place them next to each other.** A report that shows only the quicker, pricier configuration conceals how much of the gain came from the other changes. The first result shows what is available with no money added, and the gap between the two shows what the extra dollars buy.
3. **Give both the same figures:** seconds, quality, cost per task and the number of runs behind the result. If a single configuration wins in both categories, state that.
4. **Trim the list of options.** Keep the few items that affect the decision. A long inventory of things that don't matter buries them.
5. **Name the gaps.** Any relevant option that was never tried is listed as untested. Omitting it silently is as much a failure as padding the list.
6. **Recommend one configuration**, and say what would change the choice. The owner makes the decision.

No billed run is made merely to fill an empty cell in the report.

For further reading on the subject, Anthropic publishes a cookbook, "Latency optimization on the Claude API", at https://platform.claude.com/cookbook/latency-optimization-latency-optimization.